Priya maintains a small payments library, and her automated pull request reviewer keeps pointing at problems she believes aren't there. She wants to know whether the tool is misconfigured.

She is using `/code-review`, the command of the Code Review Plugin in Anthropic's claude-plugins-official repository. The command scores each issue it finds from 0 to 100 for confidence and drops anything under a threshold. For complaints about too many false positives, the plugin's README points out that the default threshold of 80 already filters most of them.

It gives Priya two further steps. She can make her CLAUDE.md, the guideline file that the review agents check changes against, more specific about what matters. She can also reread each flagged item and consider whether the issue is actually valid before dismissing it.